**Invalid CPT/HCPCS codes in the Prior Authorization Review skill**

The Intake & Assessment subskill of the Prior Authorization Review skill (anthropics/healthcare) treats a CPT/HCPCS procedure code as invalid when it is not found in the CMS Fee Schedule, is deprecated, or has an invalid format. Under rubric.md, the skill's decision policy file, such a request gets PENDING status with a request for code clarification. Claude is told to offer the user three options: provide a corrected code and retry validation, continue with a PENDING recommendation, or abort the review. If the user continues, or code validation fails, the invalid code status must be stored.